**Q: How do I stop my Claude agent from pasting whole card numbers into its notes?**

Use the opening of Anthropic's recommended "Payments, account numbers, and financial records" system prompt block. These are its first three sentences:

```text
Do not copy full account numbers, full card numbers or full government ID numbers into files, messages or notes unless the task needs them in full. Check who will read the result before you include any of these. Use the last four digits where a reference is enough.
```

Claude is told to write out a complete number only when the job requires it, to consider the audience first, and to fall back on the final four digits when it only has to point at an account. These sentences are guidance for Claude and enforce nothing.